**Getting Claude to follow your way of working**

Some tasks have a house method: reports that must match the company format, data that gets cleaned a certain way, CRM records that are pulled and analyzed in a preferred manner. Claude can be given a playbook for each such workflow, tool, or process and can consult it whenever that kind of help comes up. The playbook is called a skill, and the feature is Claude Skills.